# A Conversation About One Log Line per Streamed Claude Reply

Priya was adding logging to a gateway that calls the Claude API over raw HTTP and reads the Server-Sent Events (SSE) it streams back. She wanted one line per reply with an identifier, a token count and the reason the reply ended. Tomas had worked with the stream before.

**Priya:** Can I take all three values from the last event?

**Tomas:** No. The last event is `message_stop`, and `type` is its only field. Your values come earlier, from two different events.

**Priya:** Where is the identifier?

**Tomas:** At the very beginning. `message_start` opens the stream, and its `message` object has an `id` with the prefix `msg_`, along with `"type":"message"`. Keep the `id` in a variable.

**Priya:** And the tokens?

**Tomas:** `message_delta` reports usage. Here is one:

```
event: message_delta
data: {"type":"message_delta","delta":{"stop_reason":"end_turn"},"usage":{"output_tokens":12}}
```

**Priya:** So I read `delta.usage`?

**Tomas:** That path finds nothing here. `usage` is a sibling of `delta`, so you read `usage.output_tokens`. The stop reason is the one inside `delta`: `delta.stop_reason`, which is `"end_turn"` in this event.

**Priya:** When does that event show up relative to the text?

**Tomas:** After it. In a simple text reply you get `message_start`, then the content block's start, delta and stop events, then `message_delta`, then `message_stop`.

Priya wrote the handler so that it logs on the closing event, with `data` holding each event's parsed JSON:

```typescript
if (data.type === "message_start") id = data.message.id;
if (data.type === "message_delta") {
  reason = data.delta.stop_reason;
  tokens = data.usage.output_tokens;
}
if (data.type === "message_stop") console.log(id, tokens, reason);
```